**One of my developers can't log in to Claude Code through Claude apps gateway, and another gets failing model requests. What should I collect before reporting these?**

For the login issue, have the developer start Claude Code with a debug file and reproduce the problem:

```bash
claude --debug-file ./claude-debug.txt
```

Send that file together with the gateway's audit log for the same time window. For the inference issue, include the model requested, the upstreams (model providers) configured on the gateway, and the gateway's audit log for that request. Both files can hold sensitive details. The debug file records hook and MCP server output from the developer's machine, and the audit log records developer identities. Review and redact them before posting to a public issue.